`read:spend_limits` and `write:spend_limits` are the two scopes that an Enterprise Admin API key can carry for the Spend Limits API, which serves Claude Enterprise organizations and not Claude Console organizations. The read scope covers the `GET` calls: fetching one spend limit by ID, listing members' spend limit increase requests, and fetching a single request. The write scope covers the `POST` and `DELETE` calls: setting a per-user override (a limit for one member), deleting an override, approving an increase request, and denying one. The organization's primary owner selects the scopes when creating the key in claude.ai.